**Triggering a plugin suggestion from a shell command**

A marketplace operator can have Claude Code suggest a plugin after Claude runs a particular tool during the session, such as `terraform`. The operator lists up to 10 command names, each at most 64 characters, and a name must equal the recorded command exactly. Only the leading command of a compound line is recorded, so `cd infra && terraform plan` counts as `cd`.

```json
"signals": { "cli": ["terraform"] }
```

In the plugin's `relevance` block in `marketplace.json`, this signal is called `cli`.